# Design note: building for an organization limited to billing customers

**Context.** Linked billing is a beta feature of Claude Platform OAuth that charges Claude API requests to a customer's own Claude organization. Each customer is represented by a *user profile*, a record in the app owner's organization. Anthropic places a limit on some organizations that pass Claude API access on to their customers: they are *limited to billing customers*. This note covers what that limit means for an app's design.

**Every model request bills a profile.** Each one must name a linked user profile in the `anthropic-user-profile-id` header and set `bill_to` to `user_profile` in `billing_policy`, with the `user-profiles-billing-2026-10-01` beta header. The API refuses any other model request with `linked_billing_required`. The design therefore has no fallback path in which the app owner pays.

**Profiles use passthrough access.** Only profiles whose `access_type` is `passthrough` can be billed. Billing an `application` profile returns `linked_billing_required`.

**Two endpoints are usable for billing.** Traffic goes through the Messages API (`/v1/messages`), without billable code execution, or through OpenAI SDK compatibility (`/v1/chat/completions`). Message Batches and Claude Managed Agents can't bill a customer, which puts them out of reach for a limited organization. A request to add another endpoint goes to Anthropic support.

**Self-linked testing depends on app status.** The team can link a user profile to the organization that owns the app and bill that profile while the app's status is **Testing**. Under any other status, the same requests fail with `linked_billing_required`, so tests built this way need to run before the status changes.

Questions about the limit go to Anthropic support or to the organization's Anthropic account team, if it has one.